# Side by side: Claude Haiku 4.5 and Claude Haiku 5.5

Two Haiku models on the Claude API follow different pricing rules, so logic written for one does not transfer to the other.

**Prompt length.** Through the Batch API, which processes requests asynchronously at a discount, Haiku 4.5 has a single rate. Haiku 5.5 has two, selected by the size of each request's prompt. That size counts all input tokens, including cache reads and cache writes.

| Model | Batch input per million tokens | Batch output per million tokens |
| --- | --- | --- |
| Haiku 4.5 | $0.50 | $2.50 |
| Haiku 5.5, prompt up to 100,000 tokens | $0.05 | $0.25 |
| Haiku 5.5, prompt over 100,000 tokens | $0.25 | $1.25 |

**US-only inference.** The `inference_geo` parameter selects where inference runs, and only Claude 4.6 and later models accept it. Haiku 4.5 is older, so a request that includes the parameter gets a 400 error, and the model always bills at standard prices. On Haiku 5.5, `inference_geo: "us"` multiplies prices by 1.1, while the default global routing leaves them unchanged.

**Reach of the 1.1x.** No token category is exempt: input, output, cache writes and cache reads all rise. On Haiku 5.5 the multiplier also applies to the higher prices for prompts over 100,000 tokens.

**Prompt cache hits.** Here the two models match. A hit, meaning a read of stored prompt content, costs 0.1x the base input price on both. Do not borrow the 0.05x multiplier, which belongs to Claude Opus 5.6 and Opus 5.5 ($0.20 per million tokens) and Claude Sonnet 5.6 and Sonnet 5.5 ($0.10). The Fable and Mythos 5.1 and 5.2 models have a lower multiplier of their own.